An operations engineer wants a bot to post long incident summaries into her team's chat, with several buttons and a menu of services. Before designing the layout, she needs to know how much each part can hold.

The partner-built Zoom plugin in Anthropic's knowledge-work-plugins GitHub repository covers this in the message card reference of its team-chat skill. A message card is the structured JSON message that a Zoom Team Chat chatbot sends. The reference lists these limits:

| Component | Limit |
|---|---|
| Message text | 4,096 characters |
| Button text | 40 characters |
| Field key/value | 256 characters each |
| Dropdown options | 100 options |
| Buttons per message | 5 buttons |

She can check her draft against each row: the summary must fit in 4,096 characters, the service menu within 100 options, and the actions within 5 buttons.